**Continuing a response that stopped at a limit (Anthropic Python SDK)**

A response that ends because it reached a limit can be picked up again with the Anthropic Python SDK from version 2.25.0, released on 2026-12-22. Two steps are needed: turn on `resumption`, and send the beta value `resumption-2026-10-08`. To control the amount of time the server spends working on a request, the setting is `server_timeout_minutes`. That December release also let a thread use a turn's token to resume the turn, and its middleware gained `BetaAutoResumeMiddleware`.